A food-delivery company screens the notes that diners leave for couriers. Its Python service has grown a cleanup routine that trims backticks and stray sentences from the reply before parsing, because the prompt says only "answer in JSON".

Anthropic's Claude moderation examples have no cleanup step. They hand the reply's text block straight to the parser:

```python
text_block = next(block for block in response.content if block.type == "text")
assessment = json.loads(text_block.text)
```

The prompt carries the formatting burden. It introduces the expected fields with "Respond with ONLY a JSON object, using the format below:" and then lays out those fields. Its final line reads: "Do not include markdown formatting or code fences in your response." Since `json.loads` receives the whole text, anything around the object matters. The delivery team should put both instructions, plus an explicit field template, into its own prompt.